**One of three tools crashed, so I returned two results. Now the Claude API rejects my request. Why?**

*The error includes `tool_use ids were found without tool_result blocks immediately after`.*

That message has two causes, and skipping a result is the first: a `tool_result` is missing for some of the `tool_use` IDs. Every `tool_use` block in the assistant response needs one `tool_result`, so three calls need three results, including one for the tool that crashed.

The second cause is ordering. The error also appears when `tool_result` is not the first content block in the user message. Put the `tool_result` blocks before any text:

```text
user: tool_result (1), tool_result (2), tool_result (3), then any text
```

Check both the count and the order before you resend.